**Porting an always-on sandbox worker from Python to TypeScript**

Claude Managed Agents environments of type `self_hosted` keep the agent loop with Anthropic and run tools on your infrastructure, through a worker that polls Anthropic's work queue. The SDK's `EnvironmentWorker` is the primary way to run one. The alternative, `ant beta:worker poll` from the `ant` CLI, has a fixed toolset and mounts no memory stores, so a team that depends on custom tools or memory stores should stay on an SDK when it changes language. Three areas change in the port.

*Credentials.* Python's `AsyncAnthropic(auth_token=environment_key)` becomes `new Anthropic({ authToken: environmentKey })`. The environment key is still supplied twice, once to the client and once to the worker.

*Stopping.* Python cancels the task that runs the worker. TypeScript passes an abort signal through the `signal` option and aborts it on SIGTERM or SIGINT. The CLI worker needs no such wiring, because it drains in-flight work and exits cleanly on those two signals.

```typescript
import Anthropic from "@anthropic-ai/sdk";
import { EnvironmentWorker } from "@anthropic-ai/sdk/helpers/beta/environments";

const environmentKey = process.env.ANTHROPIC_ENVIRONMENT_KEY!;
const environmentId = process.env.ANTHROPIC_ENVIRONMENT_ID!;
const client = new Anthropic({ authToken: environmentKey });

const ctrl = new AbortController();
process.once("SIGTERM", () => ctrl.abort());
process.once("SIGINT", () => ctrl.abort());

await new EnvironmentWorker({
  client,
  environmentId,
  environmentKey,
  workdir: "/workspace",
  signal: ctrl.signal
}).run();
```

*The image.* Python, like Go, unpacks archives with its standard library, so the old image may never have carried `unzip` or `tar`. The TypeScript SDK needs both on `PATH`, along with Node.js 22+. One requirement carries over unchanged: the SDK helpers expect bash at the literal path `/bin/bash` and do not look for it on `PATH`, so confirm that a new base image has it there.